**User-created skills is on for our Enterprise org, yet one colleague has no plugin options under Add. What's blocking her?**

Check her roles. On Claude Enterprise, a member who has custom roles needs the **Create skills** capability in at least one of them before she can create skills or add plugins of her own. The organization-wide **User-created skills** setting (or **Members can create plugins**, depending on layout) isn't sufficient by itself for such a member.

To grant it, go to **Organization settings > Roles**, open one of her roles, and set **Create skills** on the **Capabilities** tab. The dependency runs the other way too: a role can't grant a capability that's off for the organization, so if you later turn the organization setting off, her role won't override it.